"Custom instructions," a feature that lets end customers add their own directions for Claude, has no place in a non-promptable offering on Claude Platform. Such an offering relies on limits that its product enforces, and one of its guardrails is that the builder authors every instruction. Making the feature optional does not change the answer: end customers shouldn't be allowed to add custom instructions even as an option.